Users of the TypeScript email-agent demo (anthropics/claude-agent-sdk-demos) see their listeners, the scripts that react to email events, as a list of names with optional descriptions. Beside each name is a button whose text reflects the listener's state:

```typescript
{listener.enabled ? "Enabled" : "Disabled"}
```

Pressing it sends the server a `listener_toggle` message over WebSocket through `ws.send(JSON.stringify(...))`. The component responsible for this list in the Listeners specification is `ListenersPanel`, in `client/components/ListenersPanel.tsx`.